Snapchat performance reports that come with breakdowns and attribution windows are one listed capability of a component available in Claude. Others are creatives and media, audiences, and the delivery and review status shown with ad accounts, campaigns, ad squads and ads. The component is `snapchat-ads`, which belongs to the Social Ads by OG plugin in the Claude marketplace.